To see which policy gaps need attention first, a user of Anthropic's Regulatory Counsel plugin (regulatory-legal) reads a report that leads with a count of gaps needing action, the date they need it by, and the top 3. Items are then sorted under 🔴 Overdue, 🟠 Due in <30 days, 🟡 Open, 👀 Watch items, In progress and Recently closed (the last 5, each with its resolution). Below the groups sit the oldest open gap, gaps by owner and owner notifications sent. The gap-surfacer skill defines this template as Mode 2, the status report.